**The five prompt caching items available through Google Cloud**

Prompt caching on Claude Models on Google Cloud (Anthropic managed) includes five listed items:

- The 5-minute duration, which is the default
- The 1-hour duration
- Automatic caching
- Explicit cache breakpoints
- Cache diagnostics

None of the five is marked beta. The offering is the Claude API run by Anthropic and reached through a Google Cloud project, and prompt caching is one of its Messages API features. To learn which Claude models support caching, read **Availability** on the prompt caching page.